# A conversation between two engineers about thinking on Claude Fable 5.2

**Priya:** Our Claude Opus 5 service sends `thinking: {"type": "disabled"}` for simple calls. Can I keep that on Claude Fable 5.2?

**Tomas:** No. Adaptive thinking is always on for Claude Fable 5.2, so that value gets a 400 error.

**Priya:** Then I'll enable thinking with a small `budget_tokens`.

**Tomas:** That also returns a 400. You have two valid choices: drop the `thinking` field, or send this.

```json
{"thinking": {"type": "adaptive"}}
```

**Priya:** How do I control how deeply it thinks?

**Tomas:** With effort. Claude Fable 5.2 takes five levels: `low`, `medium`, `high`, `xhigh`, and `max`. The API uses `high` by default, and that is where to begin, because most of the gain in capability is already there.

**Priya:** We're paying for a strong model. Why not run everything at `max`?

**Tomas:** `max` is for measuring the model's ceiling, and for the rare task where neither time nor tokens matter. Even `xhigh` has conditions. Use it for your hardest long-running coding and agentic work, after you have measured that it helps.

**Priya:** The team next door moved from Claude Fable 5 and never mentioned the thinking rule.

**Tomas:** Adaptive thinking is already always on for Claude Fable 5 and Claude Mythos 5, so it wasn't new to them. Their one breaking change among the two Messages API rules was that Claude Fable 5.2 doesn't support forced tool use.

**Priya:** And for us?

**Tomas:** Code coming from Claude Opus 5 or an earlier Claude Opus model meets both rules as breaking changes. After you fix `thinking`, search the service for any `tool_choice` that forces a tool call.